The Capital Group plugin for Claude supplies the firm's insights into four areas: equities, fixed income, markets and economies. Alongside these, it offers Capital Group's perspectives on portfolio construction, current events and emerging opportunities. The views it delivers are Capital Group's own, and a Capital Group Capital Ideas Pro account is needed to reach them.